The MCP Apps plugin on the Claude marketplace supplies skills for creating MCP Apps. According to its listing, those skills work with the MCP Apps SDK, which is the software development kit the plugin names for this job. The listing sums up the contents in one line: "Skills for creating MCP Apps with the MCP Apps SDK."